`max_tokens=1024` is an example value for a Claude Haiku 5.5 request that runs at `low` effort, the model's cheapest and fastest level, and asks for only a two-sentence summary. The `max_tokens` parameter is the hard limit on the generated response. Even at `low` effort, that limit should leave room for thinking, so it is set above what the short visible answer needs. These Anthropic Python SDK arguments to `client.messages.create` show the combination:

```python
model="claude-haiku-5-5",
max_tokens=1024,
output_config={"effort": "low"},
```